In the Anthropic Terraform provider (public beta), the `anthropic_service_account` resource represents what its documentation calls "a pure identity: name + org." A service account, a named non-human identity, therefore consists of a name and the organization it belongs to. Authorization lives on whatever references the service account, and the documentation names federation rules as those referencing objects.